Pro, Max, and Ultra came first, and Team and Enterprise were set to come later. That was the order of plans that Anthropic gave on December 2, 2026, in the Claude changelog, for a rollout then in progress: bringing access to Claude Science (beta) into Claude on the web and the Claude desktop app.